Anyone wanting EU cybersecurity and NIS2 guidance from ENISA had, as of May 2026, only email alerts to rely on. The agency's RSS feeds ended when its new website arrived, and email remains the sole option until a replacement subscription mechanism launches, as announced at `enisa.europa.eu/rss-feeds-discontinued-new-subscription-mechanism-coming-soon`. The warning is recorded in the Regulatory Source Catalog that accompanies reg-feed-watcher, a skill in the regulatory-legal plugin of Anthropic's claude-for-legal repository.